The find-discount-limit skill belongs to Sale & Profit Check for Etsy, a plugin listed in the Claude marketplace. It finds the biggest discount an Etsy listing can take while keeping a chosen profit or margin. The skill is meant for use when a seller asks how much they can discount, the lowest price they can accept, or break-even for a sale.